**Q: I assumed the preview text the email-sequence skill writes is basically the subject line restated at more length. Correct?**

That's mistaken. The email-sequence skill in the Marketing plugin, from Anthropic's knowledge-work-plugins repository, says preview text should complement the subject line and not repeat it. It should run 40-90 characters and add context or intrigue that makes an open more likely.

Subject lines have their own rules. The skill calls for 2-3 options per email, with varied approaches: curiosity, benefit-driven, urgency, personalization and question-based. They should stay under 50 characters where possible, and the skill asks for a note on preview behavior on mobile.